**Does the DNS proof for a Sign in with Claude app expire? I was about to set a yearly reminder to redo it, plus one for each subdomain.**

You can skip the reminders. For Sign in with Claude, which is in beta, you prove control of a domain by adding the TXT record that the Claude Console gives you, and the domain stays proven afterward. The proof also reaches downward: with `example.com` proven, `auth.example.com` and `shop.example.com` are covered with no further record.

Coverage doesn't make hostnames interchangeable on a live app, though. Moving the app's homepage to a different subdomain changes its hostname, and that limits sign-in to test users until Anthropic approves the change.